A collaboration administrator at a nonprofit has three chores for a script: change how bookable spaces in Zoom are configured, swap outdated pictures of those spaces, and manage the free-or-busy calendar event for a given employee.

The Zoom plugin's Rooms API reference (`rooms.md` in anthropics/knowledge-work-plugins) lists the matching operations under the Workspaces tag:

```
PATCH  /workspaces/settings
POST   /workspaces/settings/photos
DELETE /workspaces/settings/photos
GET    /workspaces/users/{userId}/calendar/settings
POST   /workspaces/users/{userId}/calendar/settings
```

`PATCH /workspaces/settings` updates workspace settings, with operation ID `updateWorkspaceSettings`. On the photos path, POST adds a workspace photo (`AddaWorkspacephoto`) and DELETE deletes workspace photos (`DeleteaWorkspacephoto`). On the per-user calendar path, GET gets the workspace calendar free/busy event (`GetWorkspaceCalendarFree/BusyEvent`) and POST sets it (`SetCalendarFree/BusyEvent`). He supplies the employee's ID for `{userId}` and sends each request under `https://api.zoom.us/v2`.